**A session that always needs a restart for new agents**

If a Claude Code session never notices new subagent files until it is restarted, look at how it was launched. Claude Code ordinarily watches `.claude/agents/` and `~/.claude/agents/` and loads additions within seconds, but one startup flag turns that watching off for both directories, so every new file waits for a restart. The flag responsible is `--disable-slash-commands`.